**Q: Claude Code just told me `OAuth token does not meet scope requirement: user:profile`. Do I have to log out and set everything up again?**

No logout is needed. The message means the OAuth token that Claude Code has stored for your login is older than a permission scope that a newer feature needs. A scope is a permission carried by the token, and the one named in this message is `user:profile`.

Run this inside Claude Code:

```text
/login
```

Completing the sign-in gives you a new token that carries the current scopes. You can run `/login` directly while the old token is still stored.